Dana manages a product team whose Zoom meeting bot has been failing all week. A developer is about to debug it with Claude, and Dana asks what the session will produce that she can bring to the planning meeting.

If the session uses the debug-zoom-integration skill from the partner-built Zoom plugin in anthropics/knowledge-work-plugins, the specified output has four parts:

- Most likely failing layer
- Ranked hypotheses
- Short fix plan
- Verification steps

The first part names the layer, meaning the part of the integration such as auth and app configuration or media/session behavior, that is most probably at fault. It is a most likely answer and comes with possible explanations placed in ranked order. A short plan for the fix follows, and then steps for verifying it. This shape matches the skill's purpose, which is to isolate the failing layer before proposing a fix.